**Q: Can I force a confirmation for specific tool calls in the Claude Agent SDK, even when the agent otherwise skips permission checks?**

Yes, with `ask` rules, which come from settings.json. Claude Code checks them after deny rules and before it applies the permission mode. When an ask rule applies, the call goes to your `canUseTool` callback, the function that handles calls needing approval, for confirmation. This happens even in `bypassPermissions` mode, since the mode is evaluated one step later.

Deny rules come earlier, so a call that matches a deny rule is denied without reaching the callback. With sandboxing on, separate conditions govern when a bare `Bash` ask rule applies.